During a code review, Lena reads a junior colleague's route for incoming Zoom notifications. It unpacks the request, passes the event along, and only at the very end tells Zoom that the message arrived. She asks him to flip the order.

Her reason comes from the Realtime Media Streams (RTMS) quickstart in the Zoom plugin for Claude. It marks one rule as critical for the webhook handler: respond with HTTP 200 immediately, before any processing. In the quickstart's example, the acknowledgment is therefore the first statement in the `/webhook` route. Shortened, that route reads:

```javascript
// CRITICAL: Respond 200 IMMEDIATELY before any processing!
app.post('/webhook', (req, res) => {
  res.status(200).send();  // FIRST!

  const { event, payload } = req.body;

  RTMSManager.handleEvent(event, payload);
});
```

The colleague moves `res.status(200).send()` to the top, so reading the body and calling `RTMSManager.handleEvent` both happen after the reply.